Running on the user's own computer, started through `npx`, is a PDF server that supports interactive viewing and markup of documents. This local MCP server takes the place of a remote connector. The plugin built this way is PDF Viewer, found under the name `pdf-viewer` in the knowledge-work-plugins GitHub repository that Anthropic maintains.